**If I turn on thinking, will Claude know things about our internal system that it gets wrong today?**

No. Thinking on Claude Platform gives Claude space to reason before answering, but it brings in no new facts. Claude has the same three things to draw on whether it thinks or not: your prompt, any tool results, and its training.

So if details of your internal system appear in none of those, more reasoning won't produce them. You would need to supply them in the prompt or through a tool result. What thinking changes is how Claude handles the material it already has: it can test approaches, check results, and discard lines of reasoning that don't hold up before it writes the answer.